A fluent reply about tide times impressed everyone at a kayak-tour company, but the developer cannot tell whether the agent consulted the company's internal trip server to write it.

The check is to look for tool activity. The agent runs in a Claude Managed Agents session and reaches the server through an MCP tunnel, a research preview on Claude Platform that routes traffic to MCP servers in a private network. In the session opened from the Claude Console, the developer asks the agent to use one of that server's tools, for example: "Use the trip server's tool to list Saturday's departures."

When the connection works, the session shows a tool call and then its result. If the agent can't reach the server, the next stop is Anthropic's Troubleshoot MCP tunnels guide.